A dedicated service account attached at deploy time prepares a Cloud Run service for Workload Identity Federation (WIF) to the Claude API:

```bash
gcloud run deploy my-service \
  --service-account inference-worker@my-project.iam.gserviceaccount.com
```

Google issues identity tokens automatically to any workload with an attached service account. For Cloud Run, Cloud Functions, App Engine and Compute Engine (GCE), attaching the right account is the only Google-side step. It should be user-managed rather than the Compute Engine default service account.